On Microsoft Foundry, on Claude Platform on AWS and on both the Anthropic managed and Google managed forms of Claude Models on Google Cloud, Messages API requests can let Claude view, create and edit files. The same holds for Amazon Bedrock, Amazon Bedrock (bedrock-runtime) and the Claude API itself. All models are supported on the Messages API. The feature with this coverage is the text editor tool.